**Auto-Reconnection (Zoom plugin, cobrowse-sdk skill)**

Auto-Reconnection is an example page in the `cobrowse-sdk` skill of the partner-built Zoom plugin, which is kept in Anthropic's `knowledge-work-plugins` repository on GitHub. The Zoom plugin is a Claude plugin for planning, building, and debugging Zoom integrations. The page gives one instruction: "Implement reconnection handlers for transient network interruptions and refresh scenarios." For further reading it points to two references, Get Started and Features (official). Its path in the repository is `partner-built/zoom-plugin/skills/cobrowse-sdk/examples/auto-reconnection.md`.